**My agent runs every 10 minutes via a Claude scheduled deployment. Will sessions begin precisely at the timestamps in `upcoming_runs_at`?**

Not precisely. In Claude Managed Agents (beta), `schedule.upcoming_runs_at` lists the next fire times exactly as your cron schedule defines them, which makes it a good check right after you create the deployment. Actual execution has jitter, a timing offset applied to distribute load.

The jitter is up to 15 percent of the interval between runs, with a minimum of 5 seconds and a maximum of 9 minutes. For your 10-minute interval, 15 percent works out to 90 seconds. A daily schedule hits the ceiling instead: 15 percent of a day far exceeds 9 minutes, so 9 minutes is the limit.